Everything in a farm-equipment marketplace's Anthropic setup is provisioned by one Bash script built on the `ant` CLI: people, invitations, workspaces. Now the maintainer wants to add a line that registers the company's own encryption key, and she cannot work out the command name.

In the Claude Platform Admin API, customer-managed encryption keys (CMEK) are represented as external keys. Members, invites, workspaces, API keys, rate limits, service accounts, federation, and usage and cost analytics each have an `ant beta:organization` command listed. External keys are the one resource among them with none listed.

She has two routes. She can call the REST path `/v1/organizations/external_keys` under `https://api.anthropic.com` with curl, which needs an `anthropic-version` header (for example `2026-10-21`) on every request. Or she can move this step into a short Python script that uses `client.beta.organization.external_keys`, whose methods are `create` and `validate`.